**Policy for new workspaces**, on the Data retention page of the Claude Console, tells you whether Legacy zero data retention (Legacy ZDR) has been copied to an internal organization created for Enterprise Frontier Safeguards (EFS, in beta). Switch to that staff-use organization and reload the page. **Legacy ZDR** appears in place of **Anthropic managed** once it's on. Ask your Anthropic account team if it doesn't turn on.